**Our release script sets the live version of an organization plugin through the Claude Enterprise Plugins API. Afterward an admin saved an edit in claude.ai and members didn't get it. Bug?**

That is the expected behavior. A successful `POST /v1/organizations/plugins/{plugin_id}` pins the plugin to the version in `served_version_id`, and the pin counts as set through the API. While that holds, saving in claude.ai leaves the served version (the one members receive) where it is.

Either of two events ends this state: someone chooses a version in claude.ai, or a publish into the plugin goes through. Neither event removes the pin itself. The plugin remains pinned in both cases; what ends is the period in which claude.ai saves do not change the served version.